A growing volunteer program does not need every future document on day one, nor a consultant for each phase of expansion. It is faster to cover today's roles and volunteer numbers first and let Claude keep later additions consistent. A new position prompts the request "add materials for [new role]", and a new measurement prompts "expand the tracking system to include [new metric]". This incremental method is the scaling tip in Claude Academy's use case "Create a volunteer management system".